**Auditing auto mode, the egress allowlist and helper programs in Claude Desktop**

Some Claude Desktop deployment settings govern what runs unasked on members' machines or where it connects: auto mode, the workspace egress allowlist, disabled built-in tools, extension loading and signing, the local-server and always-allow switches, and a managed server's tool permissions and sign-in mode. Others point at something local: a credential or headers helper, a local MCP server's command, arguments or environment helper, or a cloud SDK directory, file, CLI or named profile. Changes to either kind appear by path, values omitted, in `local_execution_settings_changed` on the Compliance API's `claude_desktop_deployment_configuration_updated` activity, from `GET /v1/compliance/activities`.